**Questions and answers about the tools of the Stack Overflow plugin for Claude**

*How many tools come with the Stack Overflow plugin in the Claude marketplace, and what are they called?*

There are three. The plugin's marketplace page lists `so_search` first, `get_content` second and `answers` third.

*Is any tool simply named "search"?*

No. The name that contains that word is `so_search`, with the prefix `so_`. The other two tools on the list are `get_content` and `answers`.

*What is the plugin for?*

According to its listing, the plugin gives AI tools and agents a way to get at developer knowledge from Stack Overflow, and the listing calls that knowledge trusted. The short line beneath the plugin's name makes the same claim in five words: "Access Stack Overflow's trusted content".

*Who does the listing say can use it?*

The description names two groups, "AI tools and agents", as the ones that the plugin enables to access Stack Overflow's developer knowledge.

*Where is the plugin found?*

Its page is https://claude.com/marketplace/plugins/stack-overflow, where the plugin appears under the name Stack Overflow. The page includes a link labelled "Add to Claude", which opens in a new tab.